The feature eligibility table on Anthropic's API and data retention page decides the exception for beta features under HIPAA readiness. As a general rule, a Claude API feature in beta is not covered by the Business Associate Agreement (BAA), the agreement under which an organization processes protected health information (PHI). A beta feature is the exception only when that table explicitly lists it as eligible. Flagged content and legal holds are a separate exclusion, and HIPAA readiness does not cover them.